Nobody has revised the instructions of a library's reference-desk bot since it was built for an older Claude model. A volunteer developer wants to clean them up, assuming that any cleanup makes the prompt shorter and the bot quicker to respond.

A prompt audit is a valid way to trim input tokens on the Claude API. It suits instructions, skills and tool descriptions that were written for older models. The assumption has a gap, though: an audit can lengthen a tool description that said too little. If the bot's catalog-search tool had a one-line description, it may come out of the audit longer than it went in.

The developer should time the audit's changes like any other change and run them through the eval. Because the edits touch `system` or `tools`, they go in between conversations.